**Q: Can a malicious MCP server trick the MCP Inspector into calling the cloud metadata endpoint during OAuth? I run it on a cloud VM.**

The Inspector (v2) blocks that. A server chooses the URLs for OAuth discovery, registration, token exchange and revocation, so every Node client and the web backend send that traffic through a destination guard. The guard permits only `http` and `https`, and it refuses link-local and metadata addresses:

- `169.254.0.0/16`
- `100.100.100.200` and `192.0.0.192`
- the IPv4-mapped and NAT64 IPv6 forms of those addresses
- `fe80::/10` and `fd00:ec2::254`

Loopback, private (RFC 1918) and CGNAT addresses remain reachable, since local and LAN servers are legitimate targets. The guard never covers the MCP endpoint you configured, and behind `HTTPS_PROXY` blocking metadata is the proxy's job.